**Q: I'm new to Anthropic's Claude Code Migration Kit and noticed a CLAUDE.md in it. What does that file set up?**

That file, in the GitHub repository anthropics/code-migration-kit-with-claude-code, is the operating manual for Claude Code sessions working in the kit or in a repository that has adopted it. It defines a six-step process for migrating a codebase from one language to another:

1. Create the map and the rules.
2. Stress-test the rules.
3. Translate everything.
4. Compile.
5. Run it.
6. Match behavior.

The kit's README defines each step, and the prompts in `prompts/` run them. The manual also tells Claude not to improvise a different process when a prompt exists for the step.